An account manager hears that a long-standing customer's request has been flagged because the buyer went silent. He worries that the job was dropped automatically and that he will have to enter it again when the buyer calls.

Nothing was dropped. In the customer-inquiry-intake skill of the Claude for Manufacturing plugin, the flag is called stale, and the rule reads: "Stale is a visibility change, never a status change." The skill does not cancel, decline, close or no-bid an inquiry because a customer went quiet, and a timeout is never a decline.

The inquiry stays open with its provisional score and its open questions intact. What happens next remains the estimator's decision, whether that means quoting with exclusions or dropping the job deliberately. If the buyer does answer later, the reply revises the same inquiry.